**One unlink, two possible error codes**

After a customer's connection ends, your logs may show a 403 on some customer-billed requests and a 401 on others. The difference is the credential. The standard refusal for a request that bills an unlinked customer is `403 user_profile_billing_not_authorized`. When the request carries the customer's own access token, `401 authentication_error` is also possible. The connection's OAuth tokens no longer work after the unlink, and deleting your stored copies is safe. The feature involved is Linked billing, offered through Claude Platform OAuth in beta.